**Worked example: the τ-bench command inside the "Picking the Right Model" sweep**

In τ-bench, Sierra's benchmark for agentic tool use, two models take part in each conversation: an agent that calls domain tools, and a simulated user that talks to it over multiple turns. The τ-bench setup guide for Anthropic's "Picking the Right Model" workshop gives one command as the workshop run, and this is the command that the sweep wraps:

```bash
tau2 run \
  --domain airline \
  --agent-llm anthropic/<MODEL_UNDER_TEST> \
  --user-llm anthropic/claude-haiku-4-5 \
  --num-tasks 20 \
  --num-trials 1
```

Suppose an attendee compares two Claude models. The sweep is organized as a grid of configurations, and the guide's instruction is to swap `--agent-llm` for each cell. For a cell of the first model, that model's ID replaces `<MODEL_UNDER_TEST>`; for a cell of the second model, the second ID goes there. Both keep the `anthropic/` prefix, because τ²-bench routes model calls through LiteLLM and addresses Claude models as `anthropic/claude-<id>`.

The `--user-llm` line reads `anthropic/claude-haiku-4-5` in every cell. According to the guide, holding it on Haiku makes the simulated user a constant across the comparison.

Nothing in the command sets thinking or effort. Phase 2 of the workshop's `eval-audit-and-sweep` skill, the sweep phase, covers those through a tau2-bench-specific companion file that it reads. That file tells the skill where the harness must be patched for thinking and effort. It also identifies the 20 stratified airline tasks to use and explains how the results are read.